**Does Anthropic itself work by sharing half-finished stuff internally, the way Claude's Explore page encourages?**

Anthropic says it does. In its December 9, 2026 announcement of Explore, it described how someone posts work in Slack, often before it's done, and says why they made it. Others try it and ask how it works, and some make their own. Anthropic says a lot of its projects start this way, and that Claude Code was first a short demo an engineer posted to get feedback. It also says the Anthropic team that builds artifacts, the things made by describing them to Claude, runs its weekly meeting in an artifact.